Two developers built a surf-forecast explainer in Python, and each configured the Azure address differently: one stored a short name, the other a complete link. They want to settle on one rule, and a C# port is coming.

The Anthropic SDK's Foundry client for Claude in Microsoft Foundry takes exactly one of two mutually exclusive parameters. `resource` is the Foundry resource name, also read from `ANTHROPIC_FOUNDRY_RESOURCE`, which the SDK expands to `https://{resource}.services.ai.azure.com/anthropic/`. `base_url` is the full URL given directly.

```python
import os
from anthropic import AnthropicFoundry

client = AnthropicFoundry(
    api_key=os.environ.get("ANTHROPIC_FOUNDRY_API_KEY"),
    resource="example-resource",  # do not also pass base_url
)
```

The `ANTHROPIC_FOUNDRY_BASE_URL` environment variable substitutes for the resource name in every SDK except C#. With the port in mind, they standardize on `ANTHROPIC_FOUNDRY_RESOURCE`.